**I keep seeing `:master` at the end of Zoom scopes. Does Zoom Clips have any like that, and what do I need to list all clips?**

Zoom Clips has exactly one `:master` scope in the Zoom plugin's granular OAuth scopes reference, and it belongs to the endpoint you are asking about. That reference, part of Anthropic's knowledge-work-plugins repository, gives three scopes for the "List all clips" endpoint:

```
clips:read:list_user_clips
clips:read:list_user_clips:admin
clips:read:list_user_clips:master
```

No other Zoom Clips endpoint is shown with a `:master` form. The collaborator, comment, download and single-clip endpoints are listed with a plain scope and an `:admin` variant, and the transfer endpoints with `:admin` scopes only.